**Questions and answers: status and data handling for Managed Agents event deltas**

Event deltas are live previews of an agent's response text in Claude Managed Agents. They reach a client as `event_start` and `event_delta` events on a stream connection that opted in.

**Is the feature generally available anywhere?**
No. It is in beta for every model, and in beta on the Claude API, Amazon Bedrock, Claude Platform on AWS, and Claude Models on Google Cloud (Anthropic managed). Requests need the beta header `managed-agents-2026-04-01`.

**Are preview events saved with the session?**
They are not. Both event types live only on the open stream and are never persisted. They are absent from `GET /v1/sessions/{session_id}/events` and from the event history of every session thread.

**Does that mean the conversation itself is temporary?**
No. A session is a stateful resource, and its transcript persists until you delete it. Only the previews are transient.

**Is Managed Agents eligible for zero data retention (ZDR)?**
It is not eligible, with one exception: self-hosted Managed Agents under Legacy ZDR. The fact that deltas go unsaved does not change this status.

**What about HIPAA?**
Managed Agents is not eligible for HIPAA. That holds for all of its sub-features, event deltas among them.

**Which endpoints do these data-handling terms cover?**
They apply to `/v1/agents`, `/v1/sessions`, and `/v1/environments`.